Claude's NPI Registry connector serves several roles that work with US provider data and National Provider Identifiers (NPIs). Healthcare administrators use it to verify credentials, validate billing information and maintain provider directories. Healthcare IT developers build provider lookup features and validate NPIs in EHR systems. Compliance officers review the license numbers and states on a record, validate NPIs for regulatory submissions and audit enrollment data. It also suits medical affairs teams, healthcare recruiters, clinical research coordinators and health services researchers. License details are provider-reported, so active status is confirmed with the state licensing board.